Key checks by Anthropic happen more often than a **Verify** click might suggest. On Claude Platform and Claude Enterprise, a customer-managed encryption key (CMEK) is checked whenever you verify it, attach it to a workspace, or view it on claude.ai. Every check, including one set off by a view, writes four access-denied errors to AWS CloudTrail. Those errors are expected.